A data engineer named Tomás returns from lunch, sends a message to his coding assistant and sees that the prompt cache missed. He wants to know why, and whether switching how hard the model works mid-task will cause another miss.

Claude Code 2.1.260 added a likely cause for prompt-cache misses in two places: the `/cost` command and the status line's `prompt_cache` field. Examples of the causes are changed tool definitions, a changed system prompt, or a session left idle past the TTL, the cache's time to live. If his break ran past the TTL, that is a cause Tomás could see there.

For his second question, the same release improved `/effort` on Claude Fable 5.1. On that model, changing effort mid-session no longer invalidates the prompt cache.